**How far back can an admin trace a model reply to its session on self-hosted Claude Managed Agents? And will that lookup show the text of the chat?**

By default, 45 days. The server keeps a record of each model reply for that long, and the record survives even if someone deletes the session in the meantime. An administrator uses it to find the session and the people behind a reply.

The lookup won't show the chat, because these records hold no conversation content. They hold IDs. When your deployment uses single sign-on, they also hold people's identifiers, which can be email addresses.